**Is there an official getting-started guide for Claude Cowork?**

Yes. Anthropic published "The Claude Cowork product guide" on June 5, 2026. It is a practical guide for people starting out with Claude Cowork, which Anthropic describes as its knowledge work agent: a tool to which a user delegates work instead of only asking questions. By Anthropic's description, the guide shares how to get started, including the workflows, habits and plugins that turn ideas into polished deliverables. Those three topics, namely the workflows people run, the habits they build and the plugins they use, are how the company summed up the guide when it announced it on claude.com.